**Which Recruiter BFF Skill Fits the Situation?**

Recruiter BFF is a job search plugin in the Claude marketplace whose skills, its named task components, each suit a different moment in a search. This guide covers five situations, based on how the plugin's listing describes each skill.

**You are just beginning.** Use job-search-setup, for example by saying "help me start a job search." Working from your resume, it sets up the search and creates the searches that all the other Recruiter BFF skills reuse.

**Your resume or profile needs work.** Choose your-materials, which responds to requests like "review my resume." It improves resume bullets and summary, your LinkedIn headline and About section, and written application answers, keeping them in your own voice.

**You want help from people you know.** The contacts skill compares your LinkedIn connections export with the companies you are pursuing and picks one next move for each person.

**You have applied, or want to see where things stand.** Tell application-tracker "I applied to X" or "add this to my tracker," or ask "what's in my pipeline." Applications go into a plain CSV file in your own folder, and the skill reports on the pipeline.

**An interview or screen is coming up.** Mentioning it is the cue for interview-guide-engine. From the job posting and your own background, it builds a guide specific to the role and keeps that guide current round by round.